**Is Claude Desktop usage visible per person?**

*My company just enabled usage analytics for Claude Desktop on 3P. I figured admins only get a company-wide total. Can they actually see my own numbers?*

They can. When an organization managed from the Enterprise Admin Console turns on usage analytics for Claude Desktop in third-party (3P) mode, its administrators can see each user's sessions, tokens and estimated cost. Your app reports those counts to Anthropic, and administrators view them user by user. The reports hold no prompt, response or file content, so they show how much you used Claude Desktop without showing what you wrote or received. This visibility depends on the organization having switched usage analytics on.